Connectors that search papers are something Claude may offer while you use Claude Science, its set of science plugins. A connector lets Claude use an outside service, and these ones search papers in your field. The offer can come when you look for papers in a chat, though Claude isn't certain to make it each time.